**Q: AWS shop here. I'd been treating every way of reaching Claude on AWS as interchangeable. For reasoning support, are they?**

They match for the Messages API and differ for Managed Agents. Thinking, the feature in which Claude reasons through a request before answering, is listed this way:

| AWS offering | Messages API | Managed Agents |
| --- | --- | --- |
| Claude Platform on AWS | All models | All models |
| Amazon Bedrock | All models | Not listed |
| Amazon Bedrock (bedrock-runtime) | All models | Not listed |

If your application only makes Messages API calls, any of the three supports thinking. For thinking in Managed Agents, where it is always on, Claude Platform on AWS is the AWS offering that lists it.